**Finding subscribable cameras in a Zoom RTMS stream**

A client that wants to know whose camera stream is available for subscription can watch two Zoom RTMS events, numbered 8 and 9. The partner-built Zoom plugin (anthropics/knowledge-work-plugins) called them new in the March 2026 notes of its manual WebSocket example, naming 8 `PARTICIPANT_VIDEO_ON` and 9 `PARTICIPANT_VIDEO_OFF`. These numbers are event types, separate from the signaling `msg_type` values 8 and 9. When event 9 arrives, the example drops each listed participant from its tracking set:

```javascript
case 9:  // PARTICIPANT_VIDEO_OFF
  for (const participant of participants) {
    activeVideoUsers.get(streamId)?.delete(participant.user_id);
  }
  break;
```